How many words fit in a million tokens depends on which tokenizer a Claude model uses. About 750k words is the estimate for models that predate Claude Opus 4.7. The smaller estimate of roughly 555k words, equivalent to around 2.5M Unicode characters, belongs to the current tokenizer, which arrived with Claude Opus 4.7.